So that missing information never counts as a zero, any criterion marked with a dash (cannot assess) earns no points and also drops its weight from the total a candidate is measured against. Each remaining criterion contributes its score divided by 3, times its weight: everything for a 3, two-thirds for a 2, one-third for a 1, nothing for a 0. The sum is then expressed as a percentage of the weight actually assessed. Every candidate is scored by this one formula in hiring-screener, a skill in Anthropic's Small Business plugin.